**Worked example: two transcripts in one Batch API run**

The Batch API processes requests asynchronously at a 50 percent discount on input and output tokens. Suppose a run summarizes two meeting transcripts with no caching. Request A has an 80,000-token prompt, request B has a 120,000-token prompt, and each produces 2,000 output tokens.

**On Claude Haiku 5.5.** This model is priced by prompt length, with higher prices for prompts over 100,000 tokens. Batch rates are $0.05 input and $0.25 output per million tokens up to the threshold, and $0.25 input and $1.25 output above it.

| Request | Input | Output | Total |
| --- | --- | --- | --- |
| A (80,000 tokens) | $0.004 | $0.0005 | $0.0045 |
| B (120,000 tokens) | $0.03 | $0.0025 | $0.0325 |

Every request is priced separately, so B's size has no effect on A, and a request billed earlier keeps the prices it was billed at. Caching would not move B to the lower prices. Cache reads and cache writes both count toward prompt length, and a request above 100,000 tokens pays the higher prices even if part of its prompt is a cache hit.

**On Claude Sonnet 5.6.** Batch rates are $1 input and $5 output per million tokens for both requests, giving $0.09 for A and $0.13 for B. No threshold applies, because Claude 4.6 and later models (other than Claude Haiku 5.5) and Claude Mythos Preview bill the full 1M token context window at standard pricing. A 900k-token request and a 9k-token request share one per-token rate, and both the batch discount and the prompt caching discount apply at standard rates over the entire window.